**Q: I hit Esc on Claude Code's classifier charge notice to get out of auto mode, but the notice came right back. Doesn't cancelling turn auto mode off?**

Cancelling doesn't change your permission mode. The notice, which says "this session isn't eligible", pauses the action auto mode was about to check. Pressing **Esc** or **Ctrl+C** means that paused action doesn't run and the current turn stops, but the session stays in auto mode. The notice therefore appears again before the next checked action.

To stop using auto mode in Claude Code, answer the notice first and then switch permission modes with `Shift+Tab`.